Choosing tool categories and sub-agents, drafting a system prompt from a blank page, and providing mock data (borrowed from another breakout or written by hand) are tasks that most exercises in Anthropic's agent-sdk-workshop have already handled for the participant. In one breakout all three fall to the person building the agent. That extra effort is the price of greater freedom over the design, and it is the tradeoff that defines the Freeform breakout.